**I got `[ENOSPC]` starting an SSH session in Claude Desktop, so I assumed the server's disk was full. It has plenty of room, though.**

The full disk may be on your own computer. In Claude Desktop SSH remote sessions, the install errors `[ENOSPC]` and `[EDQUOT]` mean that a disk or a quota is full, and the start of the message under **View details** tells you which machine to clean up.

If the message begins with `Couldn't prepare the deploy locally`, free space on the device that runs Claude Desktop. With any other opening, free space on the host, specifically in the SSH user's home directory. A full quota can cause the error as well as a full disk.